**I've been asked to write our internal rule for how we name Claude models in code, and I want to understand version pinning before I do. Where does Anthropic explain it?**

Read "Model IDs and versioning" in the Claude Platform documentation: https://platform.claude.com/docs/en/about-claude/models/model-ids-and-versions. That one page describes how model IDs, aliases and pinned snapshots work, so the three topics your rule depends on are together.

Your rule should also allow for the ID of one model varying by platform. Claude Mythos 5.1, which requires verification through one of Anthropic's programs, is `claude-mythos-5-1` on the Claude API and Microsoft Foundry, `anthropic.claude-mythos-5-1` on Amazon Bedrock, and `global.anthropic.claude-mythos-5-1` on Amazon Bedrock (bedrock-runtime).